Long sessions in a family history research agent on `claude-sonnet-5-6` get summarized to save space. Right after a summary, the next Claude API request fails with a 400 error containing "The block is bound to a different conversation", and the message doesn't say what changed.

The error means that a thinking block failed the prefix check because content before it differs from when Claude produced it. The message names the change only where the API can tell. When it names none, compare the requests yourself. One cause fits this timing: a compaction block, which summarizes earlier messages, was sent without removing the messages it summarizes.

Retrying the same request can't work. While the code is being fixed, send the beta header `thinking-binding-controls-2026-08-01` with adaptive thinking and `thinking.block_binding.prefix_mismatch_behavior` set to `"drop_block"` on every later request in that conversation.